# Decision guide: ask, fall back or exclude

When data is incomplete or doubtful, the inventory-planner skill in Anthropic's Small Business plugin directs Claude to respond according to what is wrong.

**Ask the owner when:**

- *The stock count has no as-of date.* This is the date on which the count was true, and the accuracy of everything depends on it. The skill calls a stale count the most common silent error. Exported CSV files almost never include the date, and the skill describes it as "the difference between a stockout date that is right and one that is two weeks late."
- *A Shopify store sells bundles or kits.* A bundle sale uses up component stock, so Claude asks how components are tracked before trusting the numbers.
- *An item has no vendor.* The vendor is needed for drafting purchase orders. The item is grouped as "vendor unknown" and the owner is asked.

**Fall back and say so when:**

- *The item name is missing.* The report uses the SKU and states that the name is missing.
- *Unit cost is missing.* Cost supplies the dollar figures on the buy list, so that item is reported in units only, with an explanation.
- *Pack size or MOQ (minimum order quantity) is missing.* Quantities are rounded to whole units, with a note that it was not applied.

**Carry on when** unit price is missing. It is optional, and useful for overstock cash and margin context.

**Exclude when** a Shopify order was cancelled or refunded. Such orders do not count toward units sold.